The volunteer coordinator at a food bank uses an agent to tick boxes on a crowded shift roster. Its clicks keep landing just beside the box: close, but not on it.

Anthropic's guide "Best practices for computer and browser use with Claude" (May 13, 2026, for Opus 4.6, Sonnet 4.6, Haiku 4.5 and Opus 4.7) gives three likely causes for clicks that reach roughly the right area but miss. The target may be very small, such as a checkbox, icon or toggle. The source image may have been 4K or higher and lost detail during downscaling. Or the image may be distorted by a forced non-native aspect ratio.

The suggested fixes are to set `enable_zoom: True` in the computer tool configuration for dense UIs, which lets the model inspect a region at higher resolution; to capture at a lower DPI or crop to the relevant region before downscaling; and to preserve the source aspect ratio when resizing.